`claude plugin restore-set-aside`, the Claude Code command (v2.1.321 or later) that restores or deletes set-aside plugin options and secrets, needs the plugin's full `name@marketplace` id. Copy that id from the note that `claude plugin list` prints when run without `--json`. A bare `name` matches nothing, so confirm you passed the full id whenever the output reads `No options or secrets are set aside for <plugin>.`